**Research-paper tools in the Firecrawl plugin**

The Firecrawl plugin for Claude includes four tools that deal with research papers, out of the 13 tools on its Claude marketplace page. All four share the prefix `firecrawl_research_`:

- `firecrawl_research_search_papers`
- `firecrawl_research_inspect_paper`
- `firecrawl_research_read_paper`
- `firecrawl_research_related_papers`

The marketplace description of Firecrawl counts researching scientific papers among the things that the plugin helps users do, next to web search and content extraction.